piano-exercises is one of the skills in the Sight Reading plugin for Claude. Given a chosen level from 1 to 6, it writes new piano sight-reading exercises at that difficulty. The scale begins at first lessons and reaches about four years of playing. The skill produces two things: a PDF to print and a page that plays the exercises aloud.